For Amazon Bedrock (bedrock-runtime), Enterprise Frontier Safeguards (EFS) for customer traffic covers three models: Claude Fable 5.2, Claude Fable 5.1 and Claude Fable 5. Support is in beta and comes through the Messages API. EFS gives eligible customers these models with their safety data in a bucket that the company or the customer holds. To begin, a company follows the setup steps written specifically for Amazon Bedrock, which cover applying for and setting up EFS there.